**The "Code execution" setting and the scvi-tools upload**

"Code execution" is the setting to check when an individual Claude.ai user tries to upload the `scvi-tools` skill, the scVI-Tools skill bundle for single-cell analysis, and doesn't see skills or the Add option. The user searches Settings for "Code execution" and makes sure that it is on. Team and Enterprise plans are the exception: there, the user contacts their team admin.